**Three ways for Anthropic to get an issuer's signing keys**

Oskar consults for three clients who each want Anthropic to trust tokens from their identity provider. One provider publishes standard OIDC metadata, one exposes only a fixed address for its keys, and one hands out its public keys as a file.

The Claude API's federation issuer, created with `POST /v1/organizations/federation_issuers` for workload identity federation, covers all three. Its `jwks` field (JWKS is a JSON Web Key Set) controls how signing keys are obtained for signature verification, and `type` selects the shape:

- `discovery` resolves keys through OIDC discovery.
- `explicit_url` fetches keys from a fixed JWKS URL.
- `inline` provides a static key set.

For the first client Oskar can leave `jwks` out, because it defaults to OIDC discovery. For the second, the field looks like this:

```json
"jwks": { "type": "explicit_url", "url": "https://keys.example.com/jwks.json" }
```

The third client's keys go into an `inline` object.